**Newbie question: how do I work out the true input size of a Claude API request when prompt caching is on?**

Add three token fields together:

```text
total_input_tokens = cache_read_input_tokens + cache_creation_input_tokens + input_tokens
```

`cache_read_input_tokens` are tokens read from the cache, and `cache_creation_input_tokens` are tokens being written to it. `input_tokens` covers only the tokens that come after your last cache breakpoint, so with cached content it is typically much smaller than the whole input. Take a 200k-token document in the cache followed by a 50-token question from a user. You would see `input_tokens: 50`, yet the request's total input is 200,050 tokens. Reading `input_tokens` alone would miss the entire document.